For a first-day handout, a law school clinic can print a single page that tells students which commands exist, what Claude can and cannot help with, which verification habits to keep, and whom to ask when they are stuck. The commands appear as a condensed table, and the contact is the professor named in the clinic's CLAUDE.md configuration file. The page comes from the onboarding skill of the legal-clinic plugin in Anthropic's claude-for-legal repository, run with a flag: `/ramp --card`.